**swift-lsp: getting SourceKit-LSP on Linux**

The swift-lsp plugin for Claude Code, published by Anthropic in `anthropics/claude-plugins-official`, provides code intelligence for Swift projects through the SourceKit-LSP language server. On Linux, the documented way to get that server is to download and install Swift from swift.org, at https://www.swift.org/download/. SourceKit-LSP is included with the Swift toolchain, and after the installation the `sourcekit-lsp` command should be available in the PATH.